Thousands of maintenance tickets arrive each week at a property-management company, and its backend already summarizes them through Amazon Bedrock's Converse API. The developer wants to try Claude Haiku 4.5 for the job but assumes she must first replace the calling code.

She can keep using Converse. Claude Haiku 4.5 is also offered on Amazon Bedrock's `bedrock-runtime` endpoint, which is the endpoint for the InvokeModel and Converse APIs. The detail to get right is the model ID, because IDs on this endpoint follow the Bedrock style. There, Claude Haiku 4.5 is `global.anthropic.claude-haiku-4-5-20251001-v1:0`, which differs from the Claude API ID `claude-haiku-4-5-20251001`.

Before committing, she should note that Claude Haiku 4.5 is a legacy model. It is still available, but Claude Haiku 5.5 is the current Haiku model and the one to consider migrating to.